**Q: I came across "Databricks Genie" on the Claude marketplace. What is it, and what is it supposed to do for my agent?**

The Databricks Genie connector exposes Genie as an agentic analytics tool over MCP (the Model Context Protocol). Its marketplace listing states the aim in one line: "Ground your agent in Genie's trusted data insights." With the connector added, Claude passes a question in natural language to Genie. Genie then searches your enterprise's structured and unstructured data, writes SQL and sends back an answer. That answer is grounded in the Genie ontology and includes deep links to the Databricks sources that it cites.